A bike repair shop's Stripe payout is 30 cents off from the deposit in QuickBooks, and the dates differ by a day. The owner asks whether that counts as a match.

Under the reconciliation logic in the month-end-prep skill of Anthropic's Small Business plugin, it does. Each processor deposit in the target month is compared with QuickBooks (QB) deposits on two conditions, both of which must hold:

```
for each processor deposit in target month:
    find QB deposit where:
        abs(QB.amount - processor.net_amount) < USD 0.50
        AND abs(QB.date - processor.arrival_date) <= 2 days

    if match found:
        mark as RECONCILED
```

The amount must differ from the processor's net amount by less than USD 0.50, and the date must be within 2 days of the processor's arrival date. A 30-cent, one-day gap meets both, so the payout is marked RECONCILED. The same test applies to PayPal, Square and Stripe.